**A slow hook stops a model change, while a failing one usually does not**

In Claude Code, a hook that hangs past its time limit prevents the requested model change. A hook that exits with some code besides 0 or 2 and produces no valid JSON has the opposite effect: the error is non-blocking, so the model changes anyway, unless it is one of the hooks whose failure blocks the change. These are the rules for the PreModelSwitch event (v2.1.251 and newer), where the time limit is 30 seconds by default.